Volunteers at a community library catalogue donated books with an agent's help. The coordinator asks for a small Python maintenance script that can check one job, show all of them, shelve the finished ones and erase the mistakes.

All four tasks map to methods under `client.beta.sessions`, the Python SDK namespace for existing sessions in Claude Managed Agents (beta):

```python
retrieved = client.beta.sessions.retrieve(session.id)
print(f"Status: {retrieved.status}")

page = client.beta.sessions.list(agent_id=agent.id)

client.beta.sessions.archive(session.id)
client.beta.sessions.delete(session.id)
```

`retrieve` returns the session with its `.status`, and `list` returns paginated results. `archive` blocks new events while preserving history, whereas `delete` is permanent, so the script picks one of the two per job. A `running` session can't be archived or deleted; it needs a `user.interrupt` event sent by itself and a wait until it is `idle`.